**Q: I assumed extra keywords in a schema just get tolerated. Our strict tool definitions have a few custom ones, and Claude Opus 5.5 takes them. Will Claude Opus 5.6?**

Most likely not. With strict tool use or structured outputs, Claude Opus 5.6 returns a 400 error for most keywords that aren't part of JSON Schema. Acceptance by Claude Opus 5.5 tells you nothing here, because that model can accept keywords that Claude Opus 5.6 rejects.

`nullable` is one example of a nonstandard keyword. Before you switch, go through each schema you send, both for strict tools and for structured outputs, and remove or replace `nullable` and any other keyword that JSON Schema doesn't define.